**Fire risk assessment with Claude's vision capabilities**

Fire risk assessment for home insurance is one practical use of Claude's vision capabilities. An insurance company can send satellite images through the Claude API and use Claude's analysis instead of sending inspectors to every property. The analysis identifies three things:

- Dense, close-packed trees near the residence
- Difficult access routes for emergency services
- Branches overhanging the residence